`Authentication failed` is the message on the opaque `401` `authentication_error` response returned when Anthropic rejects a Microsoft Entra token during a Workload Identity Federation exchange. The response does not reveal the cause. To learn the deny reason for an Azure workload's failed attempt at a Claude API access token, open the authentication history page in the Claude Console at `https://platform.claude.com/keys/workload-identity?tab=history`.